`user_location` is a read-only block under `tools.agent_toolset_20260401.configs.web_search` in the Anthropic Terraform provider's `anthropic_beta_bedrock_agent` data source, which reads a Managed Agents agent on Amazon Bedrock. It has four strings. `city` is a city name, `country` is a two-letter ISO 3166-1 country code in uppercase, `region` is a region or state name, and `timezone` is an IANA timezone identifier such as "America/Los_Angeles".

```text
tools.agent_toolset_20260401.configs.web_search.user_location
  city      (String)
  country   (String)
  region    (String)
  timezone  (String)
```